Newcomers to the Zoom Windows Meeting SDK are advised to begin with the architecture pattern before anything else. Build errors come second and JWT authentication third. After that, the developer fixes callbacks by handling the Windows message loop and implements the required virtual methods. Video capture, the sixth step, is optional, and general troubleshooting closes the list as step seven. This sequence is recommended by zoom-meeting-sdk-windows, a skill in the partner-built Zoom plugin hosted in the GitHub repository anthropics/knowledge-work-plugins.